**Worked example: a competitor question handled with AI Visibility - Automations.app**

Suppose an analyst is asked how a brand fares against two named rivals in AI assistants' answers, and has the AI Visibility - Automations.app plugin from the Claude marketplace on claude.com. The scenario is hypothetical. The skill descriptions are those of the plugin's listing.

The analyst first notes a constraint. According to the listing, the plugin is instruction-only, without a built-in network client, telemetry or live integration. It has no built-in connection for fetching answers from assistants, so the analyst brings responses that have already been captured.

For the comparison itself, the analyst uses `ai-visibility-competitor-gap`. The brand and both rivals are examined on the same prompt panel, a shared set of prompts, and the skill identifies gaps that the evidence shows. If a manager wants a market share percentage, this skill will not make one up.

Some of the captured answers show citations, so the analyst turns to `ai-visibility-citation-map`. It analyzes the citations that are visible and the source domains they link to. Its results keep attribution, mention and actual support distinct from one another.

To present the findings, the analyst uses `ai-visibility-executive-report`, which prepares an evidence-linked briefing. Presence is separated from citation, both are separated from factual accuracy, and next actions stand apart from all three.

In this example the manager receives a briefing tied to evidence, a list of evidenced gaps against the two rivals, and a citation analysis that distinguishes being mentioned from being supported.